Through the `anthropic-user-profile-id` header, a platform on Claude Platform tells Anthropic which customer a Claude API request belongs to. After a customer has been onboarded to Enterprise Frontier Safeguards (EFS), the platform sets this header to that customer's user profile ID on every request made for them, and sends each request through the workspace that matches the request type.

```http
anthropic-user-profile-id: <customer's user profile ID>
```

One data restriction has no exceptions: a workspace with EFS on must never receive protected health information.